**Q: I put `CLAUDE_CODE_ENABLE_TELEMETRY` in our repo's project settings so everyone on the team exports OpenTelemetry data. That still works after updating Claude Code, right?**

Not as of Claude Code 2.1.282. That release changed project and local settings to ignore OpenTelemetry variables that turn on export, set the export endpoint, or capture content. `CLAUDE_CODE_ENABLE_TELEMETRY` and the `OTEL_LOG_*` variables are the changelog's named examples.

The same release made the result visible. It added a startup notice, along with entries in `/status` and `claude doctor`, that list telemetry variables in a project's settings files that were ignored or that turned telemetry off. To see which of your variables were affected, run:

```bash
claude doctor
```